Whenever a setting changes on one of its Anthropic alert URLs, a flower-delivery service deletes the registration and creates a new one, then redeploys its receiver with the new secret. This week it wants a clearer label and no more bucket alerts.

Organization webhooks (beta, Claude API) support edits in place. The Admin API's update request can change `url`, `name`, `description`, `enabled_events` and `state`:

```
POST /v1/organizations/webhooks/{webhook_endpoint_id}
anthropic-beta: webhooks-2026-10-07

{
  "name": "Key alerts",
  "enabled_events": ["external_key.failed", "external_key.recovered"]
}
```

The `enabled_events` list that you send becomes the endpoint's whole list of event types. The two storage events are left out here, so the endpoint stops receiving them. The same rule means that adding a type requires sending the existing types along with it. An empty list is the exception: it clears nothing, and the endpoint keeps the event types it had.